There are three ways to obtain a Claude Code plugin, the bundle of skills, agents, hooks, or MCP servers that installs as a unit. If a colleague hands you a folder containing one, Claude Code can load it from there. Writing one yourself is also an option. The most common path is picking it from a catalog that names plugins and says where each is fetched from, which Claude Code calls a marketplace.